**Choosing Claude Platform on AWS or Claude Models on Google Cloud in Claude Desktop**

An administrator who wants Claude Desktop to use Claude Platform on AWS sets the provider value `anthropicAws`. For Claude Models on Google Cloud, the Anthropic-managed offering, the matching value is `anthropicGoogleCloud`. Both belong to the managed configuration key `inferenceProvider`, and both arrived with Claude Desktop v19.9903.0 on 2026-12-10. The follow-up build v19.9903.1 shipped on that date too and left the configuration keys as they were.